`web-shared`, the npm package behind the example web apps in Anthropic's anthropics/commerce-agents repository, holds the session, streaming and rendering plumbing once. Components belong to the individual apps: each app's `components/generative/` folder has one entry per presentation tool, typed by that app's `lib/types.ts`. The payload schemas for those tools are in `shopping_agent/tools/presentation.py` and `merchant_agent/tools/presentation.py`. The four demo frontends are therefore four builds of the same schemas, and a deployment's own frontend is a fifth.